`sandbox_egress_restricted` is an error code that the Claude API's beta Create Service Account Workspace Member endpoint, `POST /v1/organizations/workspaces/{workspace_id}/service_accounts`, can return. It comes with HTTP status 403 and appears in the response body as the value of `error.details.error_code`. The endpoint can also return the general HTTP errors that any Claude API method can return.